**Q: The OneLogin re-sync finished after my email mapping fix. Can I tell everyone to try Claude again now?**

Check the results first. Open OneLogin's provisioning activity log, look for errors, and make sure the updated email values show up there. Then take a sample of provisioned people and confirm that each logged email has the same format that single sign-on (SSO) sends, because Claude requires an exact match. Once that looks right, ask an affected person to clear browser cookies for claude.ai and log in via SSO. Confirm as well that nobody is creating free accounts. This procedure applies to Enterprise plans and Console organizations using SCIM provisioning.